The Greenhouse plugin for Claude follows three rules about data and messages, according to its marketplace listing. First, its reads respect the Greenhouse permissions of the person using it. Second, its skills show a preview of each write or nudge and wait for that person's yes before going ahead. Third, nudges, which are messages sent on the user's behalf, go out only through the user's own chat or email tool.